"Enforce verdicts" is an option in the Inference hooks settings for Claude Enterprise organizations. Inference hooks hold governed prompts for an allow or deny verdict from the organization's AI security server. When Anthropic announced the beta on August 5, 2026, it showed the settings with Enforce verdicts switched on and prompts being sent to the organization's endpoint first.